Among the 22 tools of the Similarweb plugin for Claude, four concern site content and pages. Two use the "get-website-content-" prefix: get-website-content-subdomains-agg and get-website-content-technologies-agg. The other two use the "get-pages-" prefix: get-pages-leading-folders-agg and get-pages-popular-pages-agg. Each of the four names ends in "-agg", and all are shown in the plugin's Claude marketplace listing.